Suppose an Owner already issued a token for a Claude Enterprise MCP tunnel so that the setup component could add a certificate authority (CA), and the team then decides to supply its own CA or its own server certificate for the Helm install. Certificate setup can't be the next move. The existing token, called the setup token, has to be revoked first, and the CAs on the tunnel have to be checked. After both are done, you set up your own certificates and don't repeat the revocation when the later steps reach it.